Version 2.1.283 of Claude Code dropped one of its worker check-in environment variables and points users to another. The replacement is `CLAUDE_CODE_WORKER_CHECKIN_SCHEDULE`. The variable that was removed in that version is `CLAUDE_CODE_AUTO_BACKGROUND_WORKER_CHECKIN_SECONDS`. Someone updating an older Claude Code configuration that contains the removed name should move to the replacement variable.